On Monday a port operator's administrator saved a berth-schedule plugin edit in claude.ai, and minutes later a pipeline upload went live. Days on, the Monday edit has still not reached anyone, and the developer sees no trace of its check on the plugin record.

With content scanning on in Claude Enterprise, a version saved in claude.ai might wait: it is stored while the served version stays unchanged pending its scan. When a Plugins API upload becomes the served version, it cancels any wait. The Monday version is now served only if someone chooses it, for example by setting `served_version_id` with `POST /v1/organizations/plugins/{plugin_id}`, which pins the plugin permanently.

The plugin object's `content_scan` covers only the served version. To see the scan of a waiting version, the developer reads that version with `GET /v1/organizations/plugins/{plugin_id}/versions/{version}`, using an Enterprise Admin API key.